**Q: I believe the data-explorer template is suggested for API design and pipelines too, not only SQL. Is that so?**

It is. The data-explorer template belongs to the Playground plugin for Claude Code, which creates interactive single-file HTML explorers with controls, a live preview and a copyable prompt. Among its example topics are these three:

- A SQL query builder, covering tables, joins, filters, group by, order by and limit.
- An API endpoint designer, covering routes, methods and a request/response field builder.
- A data transformation pipeline, running source → filter → map → aggregate → output.

The same list also names a regex builder, a cron schedule builder and a GraphQL query builder.